Lars trims wordy results from his team's issue-tracker integration before Claude Code reads them, and now he wants the same trimming for shell commands. The field he has been using does nothing there.

His `PostToolUse` hook, which runs after a tool completes, returns `updatedMCPToolOutput`, and that field replaces output for MCP tools only. The preferred field is `updatedToolOutput`: it replaces a tool's output before it is sent to Claude, and it also works for built-in tools such as `Bash`. The value he returns must match the output shape of the tool in question.

One exception applies in a Cowork cloud session. There Claude Code ignores both fields for some tools, such as `AskUserQuestion` and `ExitPlanMode`, and Claude reads the original result.